A union representative at a UK school hears that colleagues may start using AI for marking. His question at the staff meeting is blunt: could a machine's comment reach a pupil when the teacher disagrees with it?

For Dolly, a platform that uses Claude to grade work and generate lesson content, the answer is that the teacher decides. Owen Morgan, Dolly's CTO, said in Anthropic's case study of the company: “Teachers always have the final say. They can edit any content or feedback before sharing it with students.”

That editing right covers both kinds of output, the content Dolly generates and the feedback it writes on student work, and it applies before anything is shared. Morgan described Dolly as “an assistant, not a replacement.” A teacher who finds a comment unsuitable can rewrite it first.